**Worked Example: Reviewing an AI-Drafted Skill for the Zoom Plugin**

Suppose a contributor to the partner-built Zoom plugin, a Claude plugin in the GitHub repository anthropics/knowledge-work-plugins, asks an AI assistant to "Create a use case for RTMS audio streaming to S3", the sample prompt in the plugin's `CONTRIBUTING.md`. The steps below apply that guide's standards to a hypothetical draft.

1. The draft names an API that the contributor cannot find in Zoom's documentation. The guide assigns technical accuracy to human review because AI may hallucinate APIs or features. It also requires verifying all claims with official documentation and forbids unverified information, so the claim comes out.

2. One paragraph guesses at behavior that no documentation describes. Speculating about undocumented behavior is on the guide's "Don't" list, so the contributor deletes the paragraph.

3. The draft lists no gotchas, meaning common mistakes and limitations. The guide says real-world gotchas need human review because they come from actual development experience. The contributor adds known limitations from that experience and places them prominently.

4. The sample code is elaborate and has never been run. Examples must be working and tested, simple and practical, and not over-engineered, so the contributor trims the code and tests it.

5. A snippet relies on a deprecated API and says nothing about it. The guide prohibits including outdated or deprecated APIs without noting it, so the contributor adds a note.

6. As final checks, the contributor confirms that no proprietary code was copied without permission and adds links to official resources.